**Q: Which key do I need to request Safety Cases, and does its age matter?**

Age matters here. To request Safety Cases, use a Console Admin API key (`sk-ant-admin01-...`) that was created while the Safety Cases API is available to your organization. A key created earlier gets a 403 error, even though the key is otherwise valid. The fix is to create a new Console Admin API key while you have access to that API.

Check what you requested before applying that fix, though. If the 403 came from reading a flagged message rather than from requesting Safety Cases, it can have other causes and other messages, so a new key may not be the answer.